**Is the tool name limit in Claude Code errors 128 or 200? I was sure it was a single number, but I've now seen both.**

Both numbers are real, and they come from two different request errors that name two different fields:

```
tools.N.custom.name: String should have at most 128 characters
tool_use.name: String should have at most 200 characters
```

The first reports a 128-character limit on the `custom.name` field of an entry in `tools`. The second reports a 200-character limit on `tool_use.name`. Read the field path at the start of the message to see which limit you hit. Claude Code classes both as request errors, not as network or server errors.